**Q: My understanding is that the SAP MDK Server plugin only helps you start a new app from scratch. I've got an existing SAP Mobile Development Kit project, so is it no use to me?**

That reading is too narrow. According to its Claude marketplace listing, SAP MDK Server, a Model Context Protocol (MCP) server for SAP Mobile Development Kit (MDK), lets developers both build and modify MDK applications with AI assistance. Project scaffolding, the part concerned with setting up a project, is just one of four kinds of work the listing names. The other three are schema lookups, action validation and rule editing. Since modifying applications is stated alongside building them, an existing MDK app falls within what the plugin is described as covering.